**Q: I have the output of `compile_single_rule`. How do I turn it into a usable ruleset?**

Merge it into a new document and validate that document again. The Claude Cookbook guide "Content policy enforcement with Claude" does it this way in Python, where `active` is the current ruleset and `addition` is what `compile_single_rule` returned:

```python
active_v2 = {
    "derived_fields": {**active["derived_fields"], **addition["derived_fields"]},
    "rules": active["rules"] + addition["rules"],
    "uncompilable": active.get("uncompilable", []),
}
assert not validate_document(active_v2, schema, context_schema)
```

Derived fields (judgments the model makes during extraction) are merged as dictionaries, the rule lists are concatenated, and `uncompilable` carries over from the old version. `validate_document` reports problems such as unknown fields or values outside an enum, so the assertion passes only when it finds none. `active` itself stays untouched.